While building a podcast research assistant in TypeScript, a developer adjusts a request setting inside the loop and sees Claude's latest reply and its tool result vanish from the next request. He had only meant to change one parameter.

In the TypeScript SDK's tool runner, the beta helper that runs tools and resends Messages API requests, `runner.params` exposes the current request parameters and `setMessagesParams()` replaces them:

```typescript
const current = runner.params.max_tokens;
runner.setMessagesParams((params) => ({ ...params, max_tokens: current * 2 }));
```

Calling `setMessagesParams()` or `pushMessages()` within the loop tells the runner that the code is managing state. The assistant message and tool result from that iteration are dropped, and the next request goes out with the developer's state. That suits a retry. If the turn should count, the developer appends the assistant message and a tool result himself.